Claude Cowork became available on web and mobile, and no longer only on desktop, according to an entry that Anthropic posted in the claude.com changelog on July 7, 2026. The entry, titled "Claude Cowork is now available on web and mobile," carried the Beta label. It listed Claude as the product, Web and Mobile as the surfaces, and Individual as the account type.